**Q: What does `auto` mean as a permission policy in Claude Managed Agents? Does it approve everything automatically?**

It doesn't approve everything. With `auto`, the Claude Managed Agents server judges each tool call, and there are three possible results. A call it judges safe runs. A high-risk call is denied. A call it cannot judge is paused.

You apply the policy to the prebuilt toolset through `default_config`:

```yaml
type: agent_toolset_20260401
default_config:
  permission_policy: {type: auto}
configs: [{name: web_fetch, enabled: false}, {name: web_search, enabled: false}]
```

This is the recommended default for the prebuilt toolset. For any tool whose calls a person must review first, use `always_ask` on that tool, and leave `mcp_toolset` at its own default, which is `always_ask`.